MCP (Model Context Protocol) servers give Claude Managed Agents access to standardized third-party capabilities, with Asana, GitHub and Linear as examples. Setting one up involves two places. At agent creation, the `mcp_servers` array declares which servers to connect to, and it has no auth field. A vault, the platform's credential store, holds the OAuth credentials. The split exists so that secrets stay out of agent definitions, which are meant to be reused.